An Anthropic-managed key is what a workspace gets by default under the beta Enterprise Frontier Safeguards on Claude Models on Google Cloud (Anthropic managed). Supplying your own takes two steps: creation in Google Cloud KMS, then registration with Anthropic in the Claude Console, on the Data retention page at the **Organization** level, under **Encryption keys**. Don't reuse the key that was created with your storage bucket for this purpose. The optional key that you set up this way is called a customer-managed key.